Tomasz volunteers as the technical person for a community sports league whose rosters live in Teable. The committee asked him to list exactly what gets added if they install the Teable plugin for Claude, so he went through its contents.

The plugin, made by Teable, includes three things:

- A Teable connection, which connects to `mcp.teable.ai`.
- `teable-app-builder`, for building, changing, running and publishing a Teable app from the user's machine with the `teable` CLI, Teable's command-line tool, instead of the in-app chat.
- `teable-assistant-ops`, for operating Teable projects through the `teable` CLI, covering tables, fields, views, records, SQL queries, automations, headless routines and apps. It requires an environment that can run shell commands.

Tomasz reported back that the league would get one connection to Teable's address plus two components that work through the CLI.